Custom tool calls in Claude Managed Agents (beta) are announced by `agent.custom_tool_use`, and the right time to handle one is when that event shows up on the stream. A thread of a workflow run (an execution of an agent-written multi-agent program) can be waiting on your client while the session still reports `running`, so an idle with `requires_action` is not a dependable trigger. In the Python SDK, give the event its own branch. This one covers allowed calls only, and `call_tool` is your own function.

```python
for event in stream:
    match event.type:
        case "agent.custom_tool_use":
            if event.evaluated_permission == "allow":
                result = call_tool(event.name, event.input)
                client.beta.sessions.events.send(
                    session_id,
                    events=[
                        {
                            "type": "user.custom_tool_result",
                            "custom_tool_use_id": event.id,
                            "content": [{"type": "text", "text": result}],
                        },
                    ],
                )
```